**Our firm already pays for LSEG and S&P Global data. Does the Cowork financial services repo have anything from those vendors?**

Yes. Alongside the core financial analysis plugin and the investment banking, equity research, and private equity add-ons, the public repository at `https://github.com/anthropics/financial-services` includes partner-built plugins from LSEG and from S&P Global. Those plugins bring each company's financial data and analytics directly into Cowork, the mode in the Claude Desktop app where these plugins run. To reach them, add the repository to Cowork as a marketplace, which puts the available financial services plugins in your marketplace for browsing and installation.